**Five questions about outcomes in Claude Managed Agents**

*What does an outcome add to a session?* It changes the session from conversation into work. You describe what "done" looks like with a task and a rubric, which is a Markdown list of criteria. The Managed Agents harness then cycles through three steps: the agent iterates on the artifact, the result is graded, and the agent revises.

*When does the cycle stop?* Three things end it. The artifact meets the rubric, the loop reaches `max_iterations`, or the work is interrupted.

*Does the agent mark its own work?* It does not. Scoring belongs to a separate grader that has an independent context window. The grader checks each iteration against your rubric and reports the gaps to the agent criterion by criterion, so the next revision has specific shortfalls to address.

*How many iterations can I allow?* `max_iterations` is an optional integer. If you omit it, the value is 3, and the highest value you can set is 20.

*Which argument of `sessions.create()` defines the outcome, and which header turns the feature on?* No outcome field exists on `sessions.create()`. An outcome is an event: you create a normal session and send it `user.define_outcome`, and `max_iterations` travels inside that event along with the task and the rubric. Outcomes also have no header of their own. Managed Agents is a beta, and the SDK sets the `managed-agents-2026-04-01` beta header automatically on every `client.beta.sessions.*` call, which covers outcomes with nothing added.